Data-plane resources on the Claude API are sessions and events. They are dynamic, and application code drives them through the Anthropic SDK on every task or every turn. Typical calls are `sessions.create()`, `events.stream()` and `events.send()`. With these an application creates a session per task, streams events, reacts to tool calls and integrates the work into its product.